**`--fail-with-body` and `ANTHROPIC_ADMIN_KEY` in Claude Desktop Admin API commands**

`--fail-with-body` is the curl option used in the terminal commands that read and replace a Claude Desktop deployment's configuration through the Admin API. It requires curl 7.76 or later. On an older curl, `--fail` works as a substitute, but it discards the error message. The commands take the Admin API key from the `ANTHROPIC_ADMIN_KEY` environment variable:

```bash
curl -sS --fail-with-body https://api.anthropic.com/v1/organizations/desktop_config \
  -H "x-api-key: $ANTHROPIC_ADMIN_KEY" \
  -H "anthropic-version: 2023-06-01"
```